**Environment variables to audit when you use Linked billing customer tokens**

With Linked billing (Claude Platform OAuth, beta), a customer's OAuth access token stands in for your operator service account's credential. Three variables deserve a check on every host involved.

**`ANTHROPIC_AUTH_TOKEN`** carries the customer's access token for an `ant` CLI command. An SDK client can read the token from it as well. The alternatives need no variable: in Python, build the client with `anthropic.Anthropic(auth_token=customer_access_token)`, and in raw HTTP, send the token as a bearer token in the `Authorization` header and leave out `x-api-key`.

**`ANTHROPIC_API_KEY`** should be unset wherever a customer's token is in use. When it is present, the `ant` CLI and any SDK client that reads `ANTHROPIC_AUTH_TOKEN` send the key instead, and Anthropic can bill you. A related trap involves no variable: if your lookup returns no token and you pass null to the SDK, it might fall back to your own credential. Stop before constructing the client.

**`CLIENT_ASSERTION_FILE`** belongs to the service that refreshes tokens. It names a file holding the client assertion, a JWT from your identity provider for the app's **Expected audience**. Anthropic's plain Python refresh sample reads it this way:

```python
assertion_file = Path(os.environ["CLIENT_ASSERTION_FILE"])
```

That sample then posts to `https://auth.claude.com/v1/oauth/token` with `httpx2`, which comes with the Anthropic SDK, passing `timeout=10`. It raises an error if `response.is_success` is false and otherwise returns `response.json()`. It includes no failure handling, so correct variables alone don't make it complete: certain retries after a failed refresh end the customer's connection, and certain failures call for pausing refreshes for all customers.